Every tool call that travels back through the model adds latency, and raw results that enter the context window cost tokens. The Claude API addresses both costs by letting Claude write code that calls your tools from a code execution container and trims or reshapes the data there first. That capability is named programmatic tool calling, and it runs on the code execution tool, version `code_execution_20260120` or later.